Every night, Amara's Python agent processes survey exports in background jobs. Each morning she wants a short report saying which jobs worked, what each one did, and where the output was written.

Those details are fields on the Python Agent SDK's `TaskNotificationMessage`, which is emitted when a background task ends. `status` is a `TaskNotificationStatus`, one of `"completed"`, `"failed"`, or `"stopped"`. `summary` summarizes the task result, and `output_file` is the path to the task output file. The message also has `task_id`, `uuid`, and `session_id`. The optional fields `tool_use_id` and `usage` (a `TaskUsage`) default to `None`, so her code checks `usage` before reading it.

```python
if isinstance(message, TaskNotificationMessage):
    print(message.task_id, message.status, message.summary, message.output_file)
    if message.usage is not None:
        print(message.usage["duration_ms"])
```